# The MCP denylist in Claude Code

Claude Code connects to MCP servers, which supply Claude with extra tools. The `deniedMcpServers` setting names the servers that Claude Code must block.

Its value is an array of objects, and each object holds exactly one of three keys. `serverName` matches a server by name, `serverCommand` is an array of the command and its arguments matched exactly, and `serverUrl` is a URL pattern with `*` wildcards. This entry blocks the server named `filesystem`:

```json
{
  "deniedMcpServers": [
    { "serverName": "filesystem" }
  ]
}
```

The setting is unset by default, so it blocks no server. An empty array has the same effect.

Any of the four settings files can hold the key: user (`~/.claude/settings.json`), project (`.claude/settings.json`), local (`.claude/settings.local.json`), or the managed settings that an organization deploys. For servers that users add, Claude Code merges the entries from all of these files into a single denylist. An administrator who wants entries that users can't remove deploys them in managed settings.

An entry in managed or user settings blocks a matching server that Claude Code loads itself. That can be a server from a deployed `managed-mcp.json`, a server from the `managedMcpServers` setting, or one of the claude.ai connectors that Claude Code fetches itself.

The denylist has a counterpart, `allowedMcpServers`, which lists the servers that users may add. When one server matches both lists, the denial wins and the server stays blocked.